`write-blog-post` is the skill in TechWolf's Content Studio plugin that writes or develops a blog post. Its description on the Claude plugin marketplace covers writing, drafting, developing ideas into drafts, and editing blog content. The posts are longer-form than LinkedIn posts, running 800-1200 words, and they have section structure.